**From a Slack mention to a posted result**

Someone tags Claude in a channel and asks it to chart last week's signups; a scheduled task can start work too. The request originates in the Slack workspace, and the tagged task gets a session in a thread under the message. Claude then reads files, writes documents, and runs code in an isolated environment built for that thread alone, and its answer appears in the thread under Claude's name. Claude Tag calls that per-thread environment the sandbox.